A developer on Google Cloud's Vertex AI who needs lessons on the web search tool, the text edit tool, the batch tool or tools for structured data can find them in Claude Academy's "Claude on Google Cloud" course. Earlier lessons in the same part deal with tool functions and schemas, message blocks, returning tool results, conversations with tools over several turns, and working with more than one tool. That part of the course is the "Tool use with Claude" module.